The Chat SDK × Claude Managed Agents quickstart needs two handler changes when it is ported to a webhook surface such as Slack, Teams, Discord, Telegram or WhatsApp. The handler must acknowledge the webhook in seconds and post its answer later, so turns are dispatched fire-and-forget instead of awaited as they are on the web adapter. It must also create a Managed Agents session for each new platform thread and keep the thread-to-session mapping, because the web shortcut of using the conversation ID as the session ID does not travel.